`GET /v1/skills/{skill_id}/versions/latest` resolves the newest version of an Agent Skill in one call to the Claude Skills API, when the request omits the `skills-2025-10-02` beta header. In that current shape, URLs identify a particular version by its version ID, which starts with `skver_`, where the beta uses an epoch-microsecond string. IDs you captured under the beta that carry the `skill_version_` prefix are accepted as input too.